**Troubleshooting: content has disappeared from a Claude profile**

Claude profiles, in beta on Ultra plans, display artifacts that the owner has added. Match your symptom to a cause.

**A deck or design vanished after you edited it.** Artifacts made from a template come off the profile when you change them. Open Share and click "Update to latest version." The update goes through the safety and policy check, and the deck or design stays off until it passes. Other artifacts remain on the profile after an edit, showing the earlier version until you update and the check passes.

**All artifacts vanished after a downgrade to the Free plan.** On Free, added artifacts don't show, their public links may stop working, and you can't add or update any. You can still remove your name, bio, links, or collections, though not add or change them. If you make the profile private, you need a Pro, Max, or Ultra plan to make it public again.

**All artifacts vanished after you joined a Team or Enterprise organization.** Choosing to use only that organization takes the artifacts off the profile and stops their public links from working. You can't add them back, but your username and profile remain. Keeping both accounts changes nothing.

**You see "Anthropic has turned off your profile for now."** If you think this is a mistake, or you've fixed the problem, reply to Anthropic's email or contact support. Should the restriction be lifted, the profile stays private until you make it public yourself.

**Your username has a typo.** Contact support, but a change isn't promised.